**Claude Code started without a directory you passed at launch**

An interactive Claude Code session (v2.1.257 or later) can start without a directory you supplied through `--add-dir` or `permissions.additionalDirectories` and show no message about it at startup. That happens when the directory is a network path: Claude Code drops it and writes the explanation to the debug log along with other startup warnings. Trying the same path with `/add-dir` puts the explanation on screen, where it reads "is a network path, which cannot be added as a working directory".